# Briefing: the Claude Tag channel settings decided by the nearest level

**Subject.** The `anthropic_beta_claude_tag_slack_channels` data source in the Anthropic Terraform provider (`anthropics/anthropic`, in public beta) returns a `settings` object for each Claude Tag channel of a Slack workspace. All six of its attributes are read-only: `enabled`, `environment_id`, `guest_policy`, `instructions`, `model` and `reply_mode`. A settings level is a place where a value can be set, either the channel itself or a level above it. Four of the six attributes share one rule, that the nearest settings level setting the value decides. This briefing covers those four.

**`enabled` (Boolean).** It states whether Claude is on.

**`environment_id` (String).** It identifies where Claude's sessions run, and the prefix shows which kind of target it is. A value starting with `env_` is an environment. A value starting with `ccpool_` is the identifier of a self-hosted runner pool.

**`model` (String).** It names the model Claude uses, in either of two forms: a model identifier, or the name of a model line. If no settings level sets it, Claude uses the product's default model.

**`guest_policy` (Attributes).** It governs what Claude does in a channel while a Slack guest is in that channel. The schema defines three nested options, `allow`, `channel_only` and `restrict`.

**Outside this rule.** The remaining two attributes behave differently. Text in `instructions` accumulates across levels, and `reply_mode` is stored only by a channel, with no level passing it on.